Who cleared the accepted risk on `oauth_conditional_access`, and on what day? Questions like this, about a person making, changing or clearing an attestation on the claude.ai Security posture page, are answered by change history. That history is incomplete in one respect, since an attestation that ends automatically only sometimes leaves a record. The place to look is the Compliance API Activity Feed, whose activities are also called events.